Ines supports developers whose laptops carry an old Node toolchain and a company script that stands in for `npm`. The script clears environment variables and changes into a scratch directory before running the real command. After a Claude Code update, plugin installs from npm became her top ticket.

Claude Code 2.1.354, dated December 21, 2026, changed the requirements for plugins installed from npm:

- npm has to be version 7 or later.
- A wrapper around `npm` has to pass on `NODE_OPTIONS`.
- The wrapper has to stay in the same folder.

Her setup missed all three. Ines upgrades npm to 7 or later on the affected machines, then edits the company script so that `NODE_OPTIONS` reaches the real `npm` and the step that changes directory is gone.